**I figured a secondary Compose host with a bad `TUNNEL_ID` would just sit idle. Is that wrong?**

It is. On a Claude Enterprise MCP tunnel running on Docker Compose, an added host with a wrong `TUNNEL_DOMAIN` or `TUNNEL_ID` in its `.env` keeps taking calls and fails them.

With your own server certificate, fix it like this:

1. Correct `.env` on each added host that has a wrong value.
2. If the tunnel ID is new, also store a connect token on that host. On Docker Compose it goes in `data/connect-token`.
3. Apply the change on every host whose `.env` or token changed, working through them one at a time.

Check the certificate against the correct domain before these steps. For a research preview tunnel, they hold only on release 3.0.0 or later.